**Quick way to briefly pause Claude's replies to artifact comments?**

*I need Claude to hold off answering comments on my published pages for a few minutes, without shutting the feature down.*

Press Ctrl+C once while the Claude Code prompt is idle and empty. That pauses automatic replies on every artifact the session is watching, not only the most recent one. An artifact here is a page the session published to claude.ai, which Claude Code v2.1.228 or later watches for comments.

The pause is short-lived: replies resume after you send your next message in the session. If you want something that outlasts your next message, stop the artifact's task in `/tasks`, or press `Ctrl+X Ctrl+K` twice within 3 seconds to end replies on all artifacts for the rest of the session.